**Which hook type holds which field since Python Agent SDK 0.1.29**

Hook callbacks in the Python Claude Agent SDK had more typed fields to read and return after release 0.1.29 filled gaps in the existing types. On the input side, `agent_id`, `agent_transcript_path` and `agent_type` went onto `SubagentStopHookInput`, while `tool_use_id` went onto both `PreToolUseHookInput` and `PostToolUseHookInput`. On the output side, `updatedMCPToolOutput` became a field of `PostToolUseHookSpecificOutput`, and `additionalContext` became a field of `PreToolUseHookSpecificOutput`.